**Telling Claude Code which program computes its managed settings**

An organization that wants Claude Code's managed settings generated by a program has to say where that program lives, because Claude Code has no fallback location for it. The location goes in the `path` field of the `policyHelper` object, and that field is mandatory once `policyHelper` appears. For a helper installed at `/usr/local/bin/claude-policy`, the administrator writes the following in `managed-settings.json`:

```json
{"policyHelper": {"path": "/usr/local/bin/claude-policy"}}
```

The full name of this setting is `policyHelper.path`.